Pointing a Terraform-managed workspace membership at a different workspace, or at a different service account, leads to a replacement: the existing resource is destroyed and a new one is created. No in-place update is available for those two changes. In the public beta Anthropic Terraform provider, this rule covers the `workspace_id` and `service_account_id` arguments of the `anthropic_workspace_service_account` resource.